**Two engineers at a whiteboard: reaching an internal MCP server**

Priya and Tomas are planning an agent on Claude Managed Agents (beta, header `managed-agents-2026-04-01`) with self-hosted sandboxes.

**Tomas:** Our build-status MCP server is reachable only from our network. Do we have to run a tunnel?

**Priya:** No. We can wrap the server as custom tools, which are tools our own code runs. We declare its tools on the agent, the sandbox worker serves them, and no tunnel is involved.

**Tomas:** What does a call look like?

**Priya:** It follows the usual custom tool exchange. The agent emits `agent.custom_tool_use` and then waits. It continues once a matching `user.custom_tool_result` is posted, and our worker is what posts it.

**Tomas:** So the worker can see our whole network?

**Priya:** Only as much as the sandbox can. The tool executes inside our sandbox, so it gets the internal services, credentials and network egress we configured there and nothing beyond them. The sandbox has to be set up to reach the MCP server.

**Tomas:** We already run the `ant` CLI worker. Can it do this?

**Priya:** It can't, because there is no way to register a custom tool implementation with it. The prebuilt worker that can is the SDK's `EnvironmentWorker`. Only the Python, TypeScript and Go SDKs include it, so we choose among those three languages.

**Tomas:** We use the sandbox-per-session pattern. Where does that worker go?

**Priya:** Inside the sandbox. In that pattern, serving custom tools means running the SDK worker there.